"Claude isn't answering in our new channel," writes a shift lead at a laundry pickup app, halfway through a planned Slack move. The developer checks her run log: two of three Terraform applies are finished.

This quiet stretch is expected. Replacing a Claude Tag channel resource (`anthropic_beta_claude_tag_slack_channel`) takes three applies. Claude was on in the old channel, so the first apply set `enabled = false` next to `deletion_protection = false`. The second apply changed the IDs in `slack`, and the block still said `enabled = false`, so Claude is off in the new channel between the second apply and the third.

She ends the gap by running the third apply, with `deletion_protection = true` and the `enabled` value that the new channel needs. The Claude Tag API behind these resources is in beta and available to Claude Enterprise organizations only.